**Programmatic tool calling: pause, execute, resume**

Programmatic tool calling, a server-side Claude API feature in which Claude composes tool calls into a script, runs that script in the code execution container. At each tool invocation the container pauses. The call executes, its result is passed back to the running code, and the script carries on from there with the value in hand. A script that invokes five tools goes through this pause five times.